Three variables and a password are on a developer's draft for getting a furniture-restoration shop's containers out through the office's forward proxy, the server that relays outbound traffic. For a Claude Enterprise MCP tunnel on Docker Compose, the draft shrinks to one variable, given to the setup component and the tunnel client:

```yaml
HTTPS_PROXY: http://proxy.example.corp:3128
```

* The address starts with `http://`, even though the variable is named `HTTPS_PROXY`.
* `HTTP_PROXY` must not be set.
* `NO_PROXY` isn't needed. Only connections to Anthropic use the forward proxy, so she has no internal hosts to exclude.

That leaves the password. When a forward proxy requires credentials, the preferred route is a rule that lets the tunnel stack through without them, so she asks the network administrator for one.